# Onboarding memo: owning our Claude Managed Agents webhook endpoint

You are taking over the service that receives webhooks from Claude Managed Agents, which is in beta on the Claude API and Claude Platform on AWS. An endpoint is the registered combination of a URL, a list of event types and a signing secret. Here is what you need in order to manage one.

**Where endpoints live.** Open the Webhooks page of the Claude Console at `platform.claude.com/settings/webhooks?workspace=default`. Every endpoint belongs to exactly one workspace, so check the workspace picker before you create anything. The URL has to be HTTPS on port 443, and its hostname has to be publicly resolvable.

**What an endpoint receives.** Only the `data.type` values in its subscription list are sent to it, and the list is evaluated at the moment an event is emitted. If a feature that needs `session.status_idled` ships on Monday and you subscribe on Tuesday, Monday's events never come, because there is no backfill. Events emitted while an endpoint was disabled are not replayed either. Add the subscription before the feature goes live.

**The secret.** Creation produces a 32-byte secret that starts with `whsec_`. Console displays it a single time, so store it securely right then. Our Python service gets it through the `ANTHROPIC_WEBHOOK_SIGNING_KEY` environment variable, which `anthropic.Anthropic()` reads in order to verify deliveries.

**Changing the address.** Never leave a redirect at the old URL, since a `3xx` response disables the endpoint immediately. Register a second endpoint with the new URL and an identical set of event types, and then delete the first. The replacement comes with a signing secret of its own, so `ANTHROPIC_WEBHOOK_SIGNING_KEY` has to change as part of the move.